**Q: I assumed the two "weaker" sandbox options in Claude Code were admin-only. Can I set them myself, and where do they go in the JSON?**

They aren't restricted to managed settings. Both `sandbox.enableWeakerNestedSandbox` and `sandbox.enableWeakerNetworkIsolation` are accepted in any settings file: user, project, local, or managed. Limits do apply in project settings (`.claude/settings.json`) and local settings (`.claude/settings.local.json`). Each key sits directly inside the `sandbox` object:

```json
{
  "sandbox": {
    "enabled": true,
    "enableWeakerNestedSandbox": true
  }
}
```

Either one reduces security. The nested option, for Linux and WSL2, exposes process information from the container's existing `/proc`. The network option, for macOS, opens a potential data exfiltration path through the system TLS trust service.